**The offline Claude Desktop `.deb` passes through a share that other people can write to before it reaches our Ubuntu devices. I verified it once after download. Is that enough?**

No. If other people can change the offline package of Claude Desktop on third-party (3P) on its way, check it again on the device.

On Ubuntu 24.04 or later, copy the `.asc` file and `key.asc` too, then repeat the `gpg` signature check and the `dpkg-deb` version and architecture check.

On Ubuntu 22.04, `gpg` is too old for that check. Run `sha256sum` on the `.deb` on the computer where you verified the signature and again on the device, and continue only if the results match. Don't send the first result along with the file, because someone who can change the file could change the result too.